**`navigate` and URLs without a scheme**

`navigate`, the driver method that opens pages in the beta browser toolset (Python and TypeScript SDKs), receives the URL as Claude wrote it. A supported model such as `claude-opus-5-6` can omit the scheme and send `example.com`. Any prefix that your URL policy adds for its own parsing doesn't change what `navigate` gets. Add the scheme inside `navigate` as well, using the same test as the policy, so the browser opens the address that was checked. In Python, where `input` is the method's `BetaBrowserNavigateInput` and holds a URL (not `"back"`, `"forward"`, or `"reload"`):

```python
import re

SCHEME_PREFIX = re.compile(r"[a-z][a-z0-9+.-]*:", re.IGNORECASE)

url = input.url
with_scheme = url if SCHEME_PREFIX.match(url) else f"https://{url}"
```